**Our inventory bot on Claude Opus 5.6 reads a stock record and jumps ahead without weighing it. I'd rather fix that with wording than with settings. What should I write?**

Put this sentence in the system prompt:

```text
After each tool result, reflect on what it shows and plan your next step before you act.
```

The line asks for more interleaved thinking, which is Claude's reasoning about a tool's result before it makes the next call or answers. It is meant for the situation you describe, where Claude moves on too fast. Claude Opus 5.6, like other models with this feature, often skips thinking when the next call is obvious. Raising effort is the other way to get more reflection on results.